**No Paxton account yet. Steps to use Paxton Legal Research in Claude?**

Sign up first, and connect afterward. New Paxton users get started at https://app.paxton.ai/sign-up. Paxton's listing says to connect Paxton Legal Research to Claude after your account has legal research access, so confirm that the account has that access before you try the connection. There may also be an administrative step: Claude workspace administrators may need to enable the connector. If you work in a Claude workspace that someone else administers, check with that person about enabling Paxton Legal Research.